# A planning conversation about how many files to give an agent

Two engineers are sizing a job for Claude Managed Agents, which is in beta (header `managed-agents-2026-04-01`). They work in Python.

**Priya:** The agent needs data, a config file and some code. Is that three separate calls?

**Tomás:** After each file is uploaded through the Files API, one array covers all three. Every extra file is one more entry in `resources`:

```python
resources = [
    {"type": "file", "file_id": "file_abc123", "mount_path": "/data.csv"},
    {"type": "file", "file_id": "file_def456", "mount_path": "/config.json"},
    {"type": "file", "file_id": "file_ghi789", "mount_path": "/src/main.py"},
]
```

**Priya:** Some inputs won't exist when the session starts.

**Tomás:** Creation is only the first chance. We pass that array to `client.beta.sessions.create()`, and later files go onto the running session with `client.beta.sessions.resources.add(session.id, type="file", file_id=file.id)`.

**Priya:** What is the ceiling?

**Tomás:** A session supports at most 500 files.

**Priya:** Your `add` call has no `mount_path`.

**Tomás:** The field that sets the file's location in the sandbox is optional. We should upload under descriptive names so the agent can identify each file. Our Java and PHP services would write it as `mountPath`, while C# and Go use `MountPath`.

**Priya:** If twenty sessions mount the same dataset, do twenty copies eat into our Files API storage limits?

**Tomás:** No. The instance inside each session gets a newly created `file_id`, but those session copies aren't counted against the limits.